Product blurbs on Aiyana's furniture store sit in a narrow card, and occasionally Claude's draft runs so long that the layout breaks. She wants a hard ceiling on output length.

The `max_tokens` body parameter of the beta Claude Messages API (`POST /v1/messages`) provides that ceiling. It is a number, with a minimum of 0, that sets the most tokens the model will generate before stopping.

```json
{
  "max_tokens": 200,
  "messages": [{"role": "user", "content": "Write a blurb for an oak side table."}]
}
```

The value is an upper bound and not a target, since the model may stop before reaching it, so a 200 setting can still yield a much shorter blurb. The largest value allowed also differs from model to model, which matters if she later switches models and raises the number for longer catalog copy.